Adding or changing plan entitlements, quotas, seat limits or usage tracking is the kind of task that one item in the Pmitz plugin for Claude is meant for, including when the work is in embedded Java. In an application built with Pmitz, this item implements the subscription plans, the feature access and the usage limits. The plugin lists it under the lowercase name `pmitz`.